An engineering manager at an insurance-comparison site tests a team of agents against one large agent. The single agent looks cheap, but its answers cite one page per claim while the team's are cross-checked.

That comparison is unfair. The Claude Cookbook orchestrator-pattern notebook for Managed Agents (beta `managed-agents-2026-04-01`) prices a frontier planner with cheap workers against a solo agent on the same frontier model, by default `claude-fable-5-1`. It notes that a frontier model left to its own judgment reads a single source per fact and comes in cheap, which is a lower-rigor product.

The solo agent needs the same `web_search` and `web_fetch` tools, the same question and the same verification standard: two independent fetches per fact, with conflicts re-checked and flagged. In Python, its `system` argument to `client.beta.agents.create` demands that:

```python
system=(
    "You research hard web questions with audit-grade rigor. Use "
    "web_search and web_fetch. For EVERY fact you report, verify it "
    "from at least two independent fetches (the authoritative page "
    "plus one corroborating source), and re-fetch when two sources "
    "disagree. Never carry a fact forward on one source or from "
    "memory. In your answer, give each fact with both source URLs, "
    "and explicitly flag any fact where sources conflicted. Before "
    "finishing, audit your own answer: list each claim and check it "
    "has two cited sources."
)
```